Named arguments in camel case shape a PHP call to Claude Opus 5.5 on Amazon Bedrock's `bedrock-mantle` endpoint: the region is `awsRegion` and the output limit is `maxTokens`. The reply arrives as content blocks, so the script picks the first one of type `'text'` with `array_find`. The class that accepts the region and makes the request is `MantleClient`, from the `Anthropic\Bedrock` namespace.

```php
use Anthropic\Bedrock\MantleClient;

$client = new MantleClient(awsRegion: 'us-east-1');
$message = $client->messages->create(
    model: 'anthropic.claude-opus-5-5',
    maxTokens: 1024,
    messages: [['role' => 'user', 'content' => 'Suggest a name for a bakery.']],
);

$block = array_find($message->content, fn ($block) => $block->type === 'text');
echo $block->text;
```